**Same event showed up twice from an MCP Events subscription. How do I spot repeats?**

Compare the `eventId` field. In MCP Events (the Beta extension `io.modelcontextprotocol/events`), every event arrives as an occurrence shaped `{eventId, name, timestamp, data, cursor}`, and `eventId` stays stable for a given upstream event. If your client sees an ID that it has already handled within the same subscription, it can discard the second copy.

Repeats are expected, because cursor-based delivery is at-least-once when the upstream is durable and the client resumes from its last cursor. Deduplicating by `eventId` is therefore one of the client's jobs. Note the scope: duplicates are discarded within a subscription.